Rowan, Rocket Money's Claude-based financial assistant, relies heavily on structured output to stay accurate, according to Chase Adams, VP of AI Engineering. Structured output lets the team run evals (evaluations) against deterministic results instead of asking a model to judge itself. Adams also told Anthropic that the team built distinct classifier fall-throughs, which catch off-topic requests early so that a conversation never drifts away from money.